**Do model names still need `anthropic.` in front on Claude Platform on AWS? Every Claude-on-AWS snippet I've copied so far had it.**

They don't. That prefix belongs to Amazon Bedrock's model IDs, and Claude Platform on AWS uses unprefixed ones. Here is the same Haiku 4.5 model in each place:

| Where | Model ID |
| --- | --- |
| Claude Platform on AWS | `claude-haiku-4-5` |
| Bedrock `bedrock-mantle` | `anthropic.claude-haiku-4-5` |
| Bedrock `bedrock-runtime` | `anthropic.claude-haiku-4-5-20251001-v1:0` |

On `bedrock-runtime`, the ID additionally takes an inference profile prefix, either `us.` or `global.`. Coming from `bedrock-mantle`, you drop `anthropic.` from this ID. Coming from `bedrock-runtime`, you replace the whole string, profile prefix and `-20251001-v1:0` ending included, with `claude-haiku-4-5`.